`skills/oauth/references/granular-scopes.md` is a reference file in the Zoom plugin, which sits at `partner-built/zoom-plugin` in Anthropic's `knowledge-work-plugins` GitHub repository. The file is a set of tables that pair Zoom API endpoints with their granular OAuth scopes, and it cites Zoom's developer documentation. Team Chat scopes are built as `team_chat:<action>:<resource>`, where the action is read, write, update or delete. Many endpoints appear with two scopes, a plain one and one ending in `:admin`, as in `team_chat:read:file` and `team_chat:read:file:admin`.